**Q: How much public backing did the Lake Tahoe lead cable cleanup get, and did Claude play any part in that side of it?**

The Tahoe Lead Removal Project gathered 832 petition signatures, which Anthropic's case study on the group presents as a demonstration of broad community support for taking the lead cables out of the lake. Claude's role here was community education. It helped the group translate complex technical information into accessible materials, and those materials were used for public engagement and petition drives. The case study credits the signatures to "informed community engagement."